The 1-in-20 rule is the any-model guideline for selecting Claude's 1-hour prompt cache duration over the 5-minute default. Count the gaps between consecutive requests in a conversation. If about 1 gap in 20 or more lasts between 5 minutes and an hour, and few gaps exceed an hour, use the 1-hour duration. Guidance written for a named model overrides this rule: on Claude Fable 5.2, Claude Fable 5.1, Claude Opus 5.5 and Claude Sonnet 5.5, sending keep-alive requests (extra calls that refresh the 5-minute cache) can be the cheaper choice.